**We post messages to our Bedrock Managed Agents sessions from AWS roles, and I was curious: can I tell from the event stream which role sent a given message?**

Look at `sent_by`. In Anthropic's example `user.message` event from Stream Events, the Managed Agents beta endpoint that streams a session's events on Amazon Bedrock, that object identifies an IAM role as the sender:

```json
"sent_by": {
  "arn": "arn:aws:iam::111122223333:role/ExampleRole",
  "role_id": "AROAEXAMPLEID",
  "type": "role_actor"
}
```

Three fields appear. `"type": "role_actor"` marks the sender as a role. `arn` holds the role's Amazon Resource Name, which in this sample ends in `role/ExampleRole`. `role_id` holds the role's ID, shown as `AROAEXAMPLEID`. The ARN and role ID above are sample values. The `sent_by` object sits at the top level of the event, beside `id`, `content`, `type` and `processed_at`.